**`thread_not_found`: handle it on every late result**

`thread_not_found` is the code of a 404 that a Claude Messages API message thread (beta) can return when a continue request sends an async tool's result. Elapsed time doesn't predict it, since a thread used moments ago can return it too. Every code path that sends a late result (a call's output delivered in a later request) needs a handler. This Python helper reads the code from an SDK error:

```python
def error_code(e: anthropic.APIStatusError) -> object:
    body = e.body if isinstance(e.body, dict) else {}
    return ((body.get("error") or {}).get("details") or {}).get("error_code")
```